Bills reach a neighborhood restaurant in every form: emailed invoices from the produce supplier, PDF statements from the linen service, paper slips the chef snaps with his phone. The owner retypes them all on Sunday nights.

The `ap-processor` skill in the Claude for Small Business plugin works a bill pile like this one end to end. It reads bills and vendor statements out of the AP (accounts payable) inbox, and it also reads them from uploaded PDFs and phone photos, so the chef's snapshots count as input. From each document it pulls out the vendor, amount, due date, and line detail. Since the plugin's workflows start in approval mode, nothing is paid until the owner says so.